Spending on subagents in Claude Code (the helpers that take delegated tasks and send their own requests) can be cut in two simple ways. First, request brief summaries from them, since many full results would fill the main conversation's context after all. Second, match the model to the job. Checking documentation links or listing which files import a module needs no large model, and the per-request price of Haiku is much lower, so add `model: haiku` to that subagent's definition.